Telemetry destinations became available outside beta in the Anthropic Go SDK with version 2.24.0 (2026-12-16). The beta telemetry destinations resource stopped sending a beta value by default, dropped its deprecated fields and took the same fields as the generally available API. From that version, `last_error`, `last_error_at` and `last_success_at` are read under `delivery_health.traces` rather than directly under `delivery_health`. The API's response to a delete carries `telemetry_destination_id` where it used to carry `id`.